Tasks that once took hours of searching and scrolling are finished in minutes, according to the CTO of a search and productivity platform committed to a user-centric experience without ads. The CTO was Bryan McCann and the platform is You.com, which uses Claude. His remark appears in Anthropic's customer story, which links this shift to user satisfaction and to You.com's position as a trusted, efficient alternative.